A library kiosk suggests books using Claude Haiku 5.5, and now and then a patron's question is refused. The developer adds a list of other models to the request, hoping that one will answer in its place, and gets a 400 error in this form:

```text
'{model}' does not support the `fallbacks` parameter.
```

The `fallbacks` field drives server-side fallback, a beta on the Claude API (header `server-side-fallback-2026-07-01`) in which the API retries a refused request on another model. Some models have no fallback models at all, and Claude Haiku 5.5 is one of them. Choosing different names for the list won't help, because the error concerns the requested model.

For this kiosk, the developer removes `fallbacks` from the request and writes the retry in the client code, sending the refused request again from there.